**`can_use_tool` in the Python Agent SDK**

`can_use_tool` is the tool permission callback in `ClaudeAgentOptions` of the Claude Agent SDK for Python. It takes a `CanUseTool` function and defaults to `None`. The callback is invoked only when the permission flow falls through to a prompt. Calls auto-approved by `allowed_tools`, by allow rules or by `permission_mode` never reach it. An allow rule doesn't pre-approve the actions that no mode auto-approves.

```python
from claude_agent_sdk import ClaudeAgentOptions
from claude_agent_sdk.types import PermissionResultAllow, PermissionResultDeny


async def handler(tool_name, input_data, context):
    if tool_name == "Write" and input_data.get("file_path", "").startswith("/system/"):
        return PermissionResultDeny(message="System directory write not allowed", interrupt=True)
    return PermissionResultAllow(updated_input=input_data)


options = ClaudeAgentOptions(can_use_tool=handler)
```